On the train home, a school administrator has a district report to get through and a reply to write. She has only her phone, she is no programmer, and she wants to talk the job through in a simple back-and-forth.

The Claude product matrix in Anthropic's Claude Cowork product guide, a table showing when to use which Claude surface, points her to Chat. It says Chat is best for conversational drafting, research and analysis in a chat interface. Its primary users are listed as "Anyone," and it runs in the browser, on desktop and on mobile, so her phone qualifies. The matrix's example task for Chat matches her evening closely: "Summarize this report and draft a response."